`client.messages.create` is the Anthropic Python SDK call that the Claude Cookbook "Tool choice" notebook (published May 15, 2024) used for its `auto` request, in which Claude Haiku 5.5 decides whether to call a tool. The client comes from `Anthropic()`. The call passes a system prompt, the model ID, the messages, `max_tokens=2048`, the `tool_choice` setting and a mock search tool. The system prompt below is shortened.

```python
from anthropic import Anthropic

client = Anthropic()

web_search_tool = {
    "name": "web_search",
    "description": "A tool to retrieve up to date information on a given topic by searching the web",
    "input_schema": {
        "type": "object",
        "properties": {
            "topic": {"type": "string", "description": "The topic to search the web for"},
        },
        "required": ["topic"],
    },
}
system_prompt = "Only search the web for queries that you can not confidently answer."
messages = [{"role": "user", "content": "What color is the sky?"}]

response = client.messages.create(
    system=system_prompt,
    model="claude-haiku-5-5",
    messages=messages,
    max_tokens=2048,
    tool_choice={"type": "auto"},
    tools=[web_search_tool],
)
```